Java services with a SPIFFE identity cannot hand the Anthropic Java SDK a token provider, yet they can still authenticate to the Claude API through Workload Identity Federation. The same approach serves other languages beyond Python and Go: put the token on disk. Obtain a JWT-SVID through a SPIFFE Workload API client for that runtime, or by running `spire-agent api fetch jwt`, and save it. The SDK finds the saved token through the path in `ANTHROPIC_IDENTITY_TOKEN_FILE`, set together with the other federation environment variables such as `ANTHROPIC_FEDERATION_RULE_ID`.